**Our identity provider refuses to register `127.0.0.1` as a redirect URI and only takes `localhost`. Does that rule out browser sign-in for our third-party Claude Desktop deployment?**

It doesn't. Claude Desktop v2.110.0 (2026-09-15) added a `redirectHost` option for third-party (3P) deployments so that organizations whose identity provider accepts only `localhost` in a registered redirect URI can complete browser sign-in. The option was added in three places: `bootstrapOidc`, `inferenceGatewayOidc` (interactive gateway sign-in), and `inferenceVertexWorkforceOidc` (Vertex workforce sign-in). The default remained `127.0.0.1`, so nothing changes until you set `redirectHost` yourself on the sign-in configuration that you use.